**Q: Coverage search comes back empty in the anthropics/healthcare prior-auth skill. Then what?**

An empty result produces a warning and a choice. When the CMS Coverage MCP Connector search finds no policy for the requested service, the Prior Authorization Review Skill tells Claude to display: "No coverage policy found for this service. This may indicate service not typically covered." The user is then offered two options. One is to continue with a general medical necessity review, and the other is to abort the review. The warning says only that the missing policy may indicate the service is not typically covered.